**Telling Claude Code a task's lifetime and polling pace**

A Model Context Protocol (MCP) server that runs jobs as tasks has two timing values to give Claude Code: how long it retains the task and how often it wants to be asked for status. It sends them in two places, the initial answer to `tools/call` and the later responses to `tasks/get`, always in milliseconds. Retention goes in `ttlMs` and the polling pace goes in `pollIntervalMs`, as in this `tasks/get` response:

```json
{
  "resultType": "complete",
  "taskId": "build-7f3a9c2e",
  "status": "working",
  "createdAt": "2026-10-22T14:03:07Z",
  "lastUpdatedAt": "2026-10-22T14:05:00Z",
  "ttlMs": null,
  "pollIntervalMs": 30000
}
```